The URL a user enters when adding an MCP connector in Claude has to reappear, matching, in the server's protected resource metadata (the RFC 9728 JSON document used for OAuth discovery). That document also tells Claude which issuer hands out tokens. The lazy-authentication example, written in TypeScript with Express, returns this object:

```ts
return {
  resource: `${BASE_URL}/mcp`,
  authorization_servers: [BASE_URL],
  bearer_methods_supported: ["header"],
};
```

`BASE_URL` appears as the issuer only because the example doubles as its own authorization server. On your server, the MCP endpoint URL goes in `resource` and your real issuer goes in `authorization_servers`.